**Jumping to either end of a line while typing in Claude Code**

Reaching the beginning or the end of a line in a Claude Code interactive session takes a single keystroke. In a draft that spans several lines, the jump stays within the logical line the cursor is on. For the beginning of that line, the shortcut is `Ctrl+A`. For the end of it, the shortcut is `Ctrl+E`. The same pair works when the prompt contains only one line.